**Q: I added `@anthropic-ai/claude-code` to `allow-scripts` in my user npm config to get past the npm 12 problem. That's a one-time pass, right? I assume I have to redo it before every Claude Code update.**

No, the setting persists. With `@anthropic-ai/claude-code` saved in `allow-scripts` at the user level, npm runs Claude Code's install scripts on every later install and update, so the postinstall step that places the native binary keeps running without further action from you.

Its reach is also wider than your global install. npm runs Claude Code's install scripts in project installs as well, whenever the project's `package.json` sets no `allowScripts` of its own. You can see what is currently saved with:

```bash
npm config get allow-scripts
```